**Who decides when an MCP resource gets read?**

Your application code does. In the Model Context Protocol (MCP), a resource is data that a server makes available, and it is the app-controlled primitive. The app chooses the moment to fetch the data and also chooses how to use it afterward. There are two typical uses: serving the user interface, and adding context to a conversation with Claude. This sets resources apart from the other two MCP primitives, since tools are functions that Claude decides to call and prompts are predefined workflows that the user decides to run.